**Invitations to a doc in Claude Docs**

An invitation to a Claude Docs doc requires the recipient to have a Claude account and to sign in to Claude before the doc opens. People in the owner's own organization need a Claude account as well. Invitees from outside the organization can ask their own Claude to work on the doc, but only within the access they were given. For example, Claude can't edit the doc for someone who has only view access.